Different doubts in a draft litigation timeline call for different labels. A date, attendee list or content claim not yet confirmed against the underlying document takes `[VERIFY: ...]`. A legal characterization, such as whether an event establishes a regulatory trigger, takes `[UNCERTAIN: ...]`. A missing Bates, exhibit or deposition page:line citation takes `[CITE NEEDED: ...]`. A question of privilege status or a borderline significance call, where counsel's judgment is needed, takes `[SME VERIFY: ...]`. All four are defined in the template used by `/chronology`, in the litigation-legal plugin of Anthropic's claude-for-legal repository.